The backend services of a parking-reservation app were updated along with its agent servers and now send the `self-hosted-2026-12-01` beta with their requests. The servers are about to go back to 0.17.0, and the developer plans to leave the client code alone.

That plan risks rejected requests. Self-hosted Claude Managed Agents 0.17.0 and earlier can refuse the `self-hosted-2026-12-01` beta, so a rollback to one of those releases has a client-side step as well as the server work.

Remove the beta from the clients, and do it while they're stopped. For the parking app, that means editing each service that calls the deployment during the window when it isn't running. The new release archive's `CHANGELOG.md` lists extra work needed to go back from each release.